**Is it true that claude.ai looks at a plugin file for secrets before sending it along?**

Yes, according to the Claude Code 2.1.323 changelog. It records a change to claude.ai chats and to Cowork tasks: both check a plugin file for secret keys before sending it. If the file may hold a secret key, they ask you first. The trigger is that the file may contain one, so you can be asked on a suspicion rather than a confirmed match. The entry describes the outcome as a question put to you before the file is sent.